**Only two statements in `anthropic-media-erasure`? Did part of the policy get cut off?**

Two is the complete policy. In the review-only Terraform copy of the Amazon S3 setup for Enterprise Frontier Safeguards (EFS) on Claude Platform, the role for erasing media can list versions and permanently delete them:

```hcl
{
  Sid       = "ListMediaVersions"
  Effect    = "Allow"
  Action    = "s3:ListBucketVersions"
  Resource  = local.bucket_arn
  Condition = { StringLike = { "s3:prefix" = ["media/*", "safeguards-data/media/*"] } }
},
{
  Sid      = "HardDeleteMediaVersions"
  Effect   = "Allow"
  Action   = "s3:DeleteObjectVersion"
  Resource = ["${local.bucket_arn}/media/*", "${local.bucket_arn}/safeguards-data/media/*"]
},
```

Both statements stay inside `media/*` and `safeguards-data/media/*`. The policy has no `s3:GetObject`, `s3:PutObject` or `s3:DeleteObject`, and no KMS action. For the real setup, the customer runs only the file from the **Connect storage** dialog box.